`organization_id` is an optional string query parameter on the Claude API's Get Connector Request Block endpoint, which retrieves the block on one directory connector. It lets a `read:compliance_org_data` or `read:org_audit` key created for all of a parent organization's linked organizations read a child organization of that parent instead of the organization the key was created in. The value is the organization's UUID or its `org_`-prefixed ID. The endpoint is in the beta Connectors API, for Claude Enterprise organizations only (not Claude Console organizations or those with HIPAA readiness enabled).